**Worked example: a mixed C and C++ repository with Clangd LSP**

Consider a developer who works in Claude Code on a large repository. Some of its files end in .c and .h, others end in .cc and .hpp. She has installed the Clangd LSP plugin, and the clangd language server, which the plugin requires, is already on her machine.

*Are her files covered?* All four endings are among those the plugin supports. It handles all common C and C++ extensions, and the ones named in its marketplace listing are .c, .h, .cpp, .cc, .cxx, .hpp and .hxx.

*What happens when she begins work?* She opens one of the .cc files. Since both the plugin and clangd are installed, opening a C or C++ file activates the language server automatically.

*What can she ask?* The listing says that the plugin gives Claude access to enhanced code understanding, and it supplies example prompts. Faced with a function she doubts, she can type "What's wrong with this function?" Before changing a data type, she can type "Find all references to this struct."

*Which listed features apply to her?* The size of her repository makes background indexing relevant, because the listing presents it as a way to improve performance on large codebases. The remaining key features are code intelligence with IntelliSense and symbol navigation, real-time diagnostics and linting (automated checks that flag problems in code), and automatic code formatting.